Anyone who wants a short overview of what shipped in Claude Code, the reasons it was built, and the way to get started can watch a recorded talk that covered all three in twenty minutes. That talk was part of the Code w/ Claude 2026 event, where it carried the title "What's new in Claude Code."